Shorter prompts alone explain little of the fall from $0.00605 USD to $0.00181 USD per request that Anthropic recorded on Claude Haiku 5.5 on October 21, 2026, after moving the Messages API compaction trigger (where the conversation gets summarized) from 150,000 to 90,000 tokens. Had each prompt been charged at the up-to-100,000-token prices, the default trigger would have cost $0.00206 USD per request, and 90,000 would have beaten it by 12%. The rest comes from staying clear of the model's long context prices.